**YUV420 (I420): the raw video format of the Zoom Meeting SDK on Windows**

YUV420, also called I420, is the planar format of raw video in the Zoom Meeting SDK on Windows, according to the Windows reference of the Zoom plugin in Anthropic's knowledge-work-plugins repository. The data consists of three planes with these sizes in bytes:

- Y plane: `width * height`
- U plane: `(width/2) * (height/2)`
- V plane: `(width/2) * (height/2)`

Added together, the planes come to `width * height * 1.5` bytes.